**Decision guide: does the SmartBear plugin fit a team's setup?**

A team that uses SmartBear products and wants Claude to reach them can check the SmartBear plugin in the Claude marketplace on claude.com against three questions.

**Is the team's tool named?** The plugin's listing says it connects Claude to SmartBear tools including Zephyr, Swagger, Reflect, QTM4J, QMetry, PactFlow, Collaborator, BugSnag and BearQ. A team working with PactFlow and Reflect, for example, finds both among the nine names, so this one plugin is the listing that applies to both. QMetry and QTM4J appear as two separate entries. For a SmartBear product outside those nine, the listing gives no direct answer: it says "including" before the names, which neither confirms nor rules out others.

**How does Claude reach the tools?** The link goes through the SmartBear MCP server, where MCP is short for Model Context Protocol. That server is the path the listing describes between Claude and the SmartBear tools, whichever of them the team uses.

**Where does the included component run?** The plugin comes with exactly one item, a connector called Smartbear, and the marketplace marks it "Runs on your computer." A person adding the plugin should therefore expect the connector to run on their own machine. Someone who uses BugSnag, Collaborator and Swagger together still gets that same single connector, since the plugin lists no others.

When the answers suit the team, the next step is the "Add to Claude" link on the plugin's page at https://claude.com/marketplace/plugins/smartbear, which opens in a new tab.